Forty rows into a planning spreadsheet, Marcus still has not run anything. He built an Agent Skill that formats recipes for his bakery's website, and he has been listing every request a colleague might send before trying a single one.

For Agent Skills evals, which are structured tests of what a skill produces, the recommended start is much smaller: 2-3 test cases. A test case is a realistic prompt, a description of the expected output, and optional input files. The advice is to avoid over-investing before the first round of results has come in, and the set can be expanded later.

Marcus should pick two or three rows from his spreadsheet, put them in `evals/evals.json` inside the skill directory, and run them. The remaining rows can wait until he has seen what the first round produces.